A Cowork plugin that speaks of a "project tracker" or "chat" category instead of naming a product needs somewhere to explain that convention. Anthropic's create-cowork-plugin skill provides a template for this: it describes the `~~category` placeholders, states that plugins "describe workflows in terms of categories rather than specific products," and lists connectors in a table with the columns Category, Placeholder, Included servers and Other options. The file goes at the plugin root and is named `CONNECTORS.md`.